**How often should we expect Anthropic to hold content longer than normal, and is it done silently?**

It is rare, and with Access Transparency enabled it is visible to you. Anthropic preserves specific content beyond the standard retention window only in rare cases. One example is a safety review that confirms severely harmful content which must be retained for an ongoing investigation.

Access Transparency, the feature that gives eligible customers an audit record through the Compliance API, treats preservation as a logged action in its own right. When content is preserved, an activity of type `cmek_preserve` is written to your Compliance API Activity Feed, with a `reason_code` stating why.